**The `--config` flag of `claude plugin install`**

In Claude Code, `--config KEY=VALUE` is the flag that supplies values for a plugin's `userConfig` options, the settings the plugin declares in its manifest, when you install from your shell. Each option takes its own `--config` flag. This command installs `my-plugin` from the marketplace `my-marketplace` and sets its `api_url` option:

```shell
claude plugin install my-plugin@my-marketplace --config api_url=https://example.com
```

You can confirm the result from the install output: once all of the plugin's options have values, it contains no `not yet set` line.